**Q: We need to tag a huge stream of short support tickets, quickly and cheaply. Is beginning with the small Claude model cutting corners?**

No. High-volume, straightforward tasks are one of the cases best suited to an efficiency-first start, which means implementing on Claude Haiku 5.5 and upgrading only for a specific capability gap. The other cases are initial prototyping and development, applications with tight latency requirements, and cost-sensitive implementations. Your ticket pipeline matches several of them.

The approach still demands rigor. Test the use case thoroughly on Claude Haiku 5.5, then evaluate whether its performance meets your requirements. In return you get quick iteration and lower development costs, and this route is often sufficient for many common applications. "Often" is not "always", so let the tagging results decide whether an upgrade is needed.